A platform administrator is asked to provision credentials for a colleague's retrieval prototype and assumes that one key will do. The prototype copies `ContextualVectorDB`, the Python class in the Claude Cookbook guide "Enhancing RAG with Contextual Retrieval" (September 13, 2024), and that class talks to two services.

```python
def __init__(self, name: str, voyage_api_key=None, anthropic_api_key=None):
    if voyage_api_key is None:
        voyage_api_key = os.getenv("VOYAGE_API_KEY")
    if anthropic_api_key is None:
        anthropic_api_key = os.getenv("ANTHROPIC_API_KEY")
    self.voyage_client = voyageai.Client(api_key=voyage_api_key)
    self.anthropic_client = anthropic.Anthropic(api_key=anthropic_api_key)
```

The `voyageai.Client` produces embeddings, so chunk text goes to Voyage AI. The `anthropic.Anthropic` client has Claude write a short context for each chunk, so full document text goes to Anthropic along with the chunk. The administrator supplies both keys, either as constructor arguments or as the `VOYAGE_API_KEY` and `ANTHROPIC_API_KEY` environment variables, which the constructor falls back to. The `name` argument is required.